**Q: I'm building an audit report of groups being added and removed in our Claude org. Some come from SCIM provisioning rather than an admin. Will both show, and do I get the group's name?**

Both origins are covered. In the Claude Compliance API feed (`GET /v1/compliance/activities`), `group_created` and `group_deleted` are recorded whether an RBAC (role-based access control) admin acted or SCIM provisioning made the change. The name is available on only one side. A `group_created` activity has both `group_id`, the new group's tagged ID, and `group_name`. A `group_deleted` activity has the tagged `group_id` of the deleted group but no `group_name` field. If your report needs a name next to each deletion, you can match its `group_id` against the group's `group_created` activity, which gives the name the group had at creation.